**Q: Before I hand this number to my accountant, what's left out of the quarterly estimate that the tax-season-organizer skill produces?**

The quarterly tax estimate from the tax-season-organizer skill in Anthropic's small-business plugin excludes eight items:

- State and local income taxes
- The QBI (qualified business income) deduction, Section 199A
- The home office deduction
- Vehicle deductions
- Depreciation / Section 179
- Retirement contributions (SEP-IRA, Solo 401k)
- The health insurance deduction for the self-employed
- Prior-year net operating loss carryforward

None of these is worked into the estimate. The skill's calculation-assumptions reference says they can meaningfully reduce the final number, and it has Claude flag them so the accountant applies them.